The git status snapshot is part of the initial context of a Claude Code subagent that isn't a fork. Claude Code reads it from your repository when the subagent starts. For a subagent running in its own worktree of that repository, it shows the worktree's branch, status, and recent commits. No snapshot is included outside a Git repository or when it is turned off, which the `includeGitInstructions` setting relates to. Explore and Plan skip it in every case.